The go/no-go reference in the grant-rfp-writer skill of Anthropic's Small Business plugin says a written decision, whether go or no-bid, should be short and name the reason. Its sample no-bid cites the disqualifying requirement, 3 federal contracts over USD 500k in 5 years when the company has 1, and notes that two more qualifying contracts before the 2029 recompete would make it a real target. Its sample go works through eligibility, mandatories, mechanics, capacity and odds, then gives a recommendation and a flag.